# How to list the files of one Managed Agents session

In Claude Managed Agents (beta), a session is one run of an agent with its own container. To see the files that belong to a session, call the Files API's `files.list` and filter it with `scope_id` set to the session's ID.

This call needs one extra step. The Files API normally takes no beta header, but the `scope_id` filter is an exception: it requires `managed-agents-2026-04-01`. The `client.beta.files` namespace does not add that header, so you supply it yourself. The method depends on how you reach the API.

**With the SDK.** Pass the header name in the `betas` array on the list call. In TypeScript, where `client` is your Anthropic client and `session` is an existing session:

```typescript
const files = await client.beta.files.list({
  scope_id: session.id,
  betas: ["managed-agents-2026-04-01"],
});
```

**Over raw HTTP.** Include this header on the file listing request that is filtered by `scope_id`:

```
anthropic-beta: managed-agents-2026-04-01
```

**With the `ant` CLI.** Anthropic's command-line tool takes the header through the `--beta` flag. With the session's ID in the shell variable `SESSION_ID`:

```bash
ant beta:files list --scope-id "$SESSION_ID" --beta managed-agents-2026-04-01
```

All three forms send the same value. The place where you write it changes: a `betas` entry in the SDK, an `anthropic-beta` header in HTTP, and a `--beta` flag in the CLI.